**`/v1/oauth/par` and `/oauth/authorize`**

These two paths on `auth.claude.com` start an approval in Linked billing (Claude Platform OAuth, beta), in this order:

1. `https://auth.claude.com/v1/oauth/par` takes a POST from your back end. This is the pushed authorization request, which delivers the approval's details from the back end so that they don't pass through the browser. Its response contains a `request_uri`.
2. `https://auth.claude.com/oauth/authorize` is the target of the browser redirect, with your `client_id` and that `request_uri`.